Will the OAuth URLs and parameters that work at `auth.claude.com` this month still work the same way later? There is no such assurance, since endpoints, parameters and behavior can all change during the beta, and production use might not be appropriate. The developer's agreement with Anthropic, for instance the Commercial Terms of Service, applies alongside the Service Specific Terms. All of this follows from the status of Claude Platform OAuth as a Beta Service, meaning prerelease software.